**The `system` field on an agent definition**

`system` is the field of a Claude Managed Agents (beta) agent definition that sets the agent's top-level system prompt. Two groups of SDKs spell it differently:

| SDK language | Field name |
|---|---|
| C#, Go | `System` |
| Ruby | `system_` |

A `system.message` event, which appends system-level context to a session on supported models, is a separate mechanism. Sending one does not replace the prompt that the `system` field established.